Priya edits a proxy address in her personal Claude Code configuration while a long session is open in her terminal, and she wonders whether she has to quit and lose her place. The answer depends on which file holds the value.

Claude Code's `env` setting maps environment variable names to string values. From user settings (`~/.claude/settings.json`) and from managed settings, which an organization deploys, Claude Code applies `env` at startup. It applies the values again in a running local session when a saved change alters the merged `env`. Priya saves this file and keeps working:

```json
{
  "env": {
    "ANTHROPIC_BASE_URL": "https://proxy.example.com"
  }
}
```

A file passed with the `--settings` flag follows a different schedule: Claude Code applies its `env` values at startup. Had Priya kept the address there, she would start a new session to pick up the edit.